**Opus 5 stays at normal speed even after the admin said yes**

A logistics startup pays for Claude Code through the Claude Console. Its admin has already switched on the higher-speed option at **Capabilities > Claude Code**, yet Deshawn, a backend developer working on Claude Opus 5, sees no speed gain.

The option is fast mode, which makes supported models up to 2.5x faster at a higher per-token price. For Claude Opus 5, where fast mode is in research preview, the admin's toggle is only part of the setup. A Console organization also needs provisioned fast mode access to use it with Opus 5.

Without that access, Deshawn's fast mode requests on Opus 5 hit the fast mode rate limit and fall back to standard speed. That explains why his work continues but isn't quicker. His organization has to get fast mode access provisioned before Claude Code can run Opus 5 at the higher speed.